"Building multi-agent systems: When and how to use them," published by Anthropic on January 23, 2026, names three effective boundaries for splitting work between agents. The first is independent research paths, such as "market trends in Asia" versus "market trends in Europe," which can proceed in parallel with no shared context. The second is separate components with clean interfaces: given a well-defined API contract, frontend and backend work can run in parallel. The third is blackbox verification, in which a verifier only runs tests and reports results and so needs no implementation context.